**Building a four-command batch utility with the Claude Ruby SDK**

A short script can cover the everyday handling of Message Batches, the Claude API feature for submitting a group of requests and collecting their results later. The Ruby SDK groups the operations under `client.messages.batches`: `create`, `retrieve`, `results_streaming`, `cancel` and `list`. This utility leaves `create` to the application and wraps the other four. It assumes `client` is a configured SDK client.

```ruby
command, id = ARGV

case command
when "ls"
  client.messages.batches.list.auto_paging_each { |batch| p batch }
when "wait"
  sleep 60 until client.messages.batches.retrieve(id).processing_status == :ended
when "stop"
  client.messages.batches.cancel(id)
when "report"
  client.messages.batches.results_streaming(id).each do |entry|
    result = entry.result
    if result.type == :errored
      puts "[#{entry.custom_id}] #{result.error.error.type}"
    else
      puts "[#{entry.custom_id}] #{result.type}"
    end
  end
end
```

The `ls` command walks the existing batches by attaching `auto_paging_each` to the `list` call.

With `wait`, the script retrieves the batch, looks at its status, and sleeps for a minute whenever the status is anything other than `:ended`. It returns to the shell once the batch has finished, so `wait` can be chained ahead of `report`.

Running `stop` with a batch ID cancels that batch through `cancel`.

For `report`, the method name matters: Ruby offers `results_streaming` and has no `batches.results`. Each entry exposes its outcome as `entry.result`. Because entries have no fixed order, every line starts with `entry.custom_id`, which tells the reader which request it describes. A failed request has the type `:errored`, and the kind of failure is nested two levels deep, which is why `error` appears twice in `result.error.error.type`.